After Claude builds a report or chart in its sandbox with the code execution tool and the file is created in the Files API, an application downloads it with a call that depends on its language. PHP code uses `$client->files->download()`. Java and Rust use `client.files().download()`, while C# and Go use `client.Files.Download()`. Python, TypeScript and Ruby share `client.files.download()`, and the CLI command is `ant files download`. Each of these maps to the HTTP request `GET /v1/files/{file_id}/content`.